**From product name to label in a local session object**

A chat held in the Claude in Chrome extension's built-in chat is labeled `claude_in_chrome` in the Compliance API's local session objects for Claude Enterprise. Work in Claude Code is labeled `claude_code`, Claude Science gets `claude_science`, and Cowork in Claude Desktop running on the user's machine gets `cowork`. When no product was recorded for a session, the label is `null`, so code must accept an empty value. The field carrying the label is `product_surface`.